A backend developer on a Max subscription updates Claude Code and reads that Opus 4.6 will now start at a different level of thoroughness. She has one hard concurrency bug ahead of her and wants more depth for that single request without changing everything else.

Claude Code 2.1.68 made Opus 4.6 default to medium effort for Max and Team subscribers. Anthropic's changelog says medium effort works well for most tasks and calls it "the sweet spot between speed and thoroughness." The setting is not locked, and she can change it anytime with `/model`.

For the one difficult bug, the same release offers a narrower tool. Version 2.1.68 re-introduced the "ultrathink" keyword, which enables high effort for the next turn. She uses the keyword when she asks about the bug and leaves the medium default in place for her routine edits.